A client certificate, its key, and any OAuth client secret need a way to reach the server when you run self-hosted Claude Managed Agents on Kubernetes and fetch short-lived model gateway tokens with the `oauth_exchange` supplier. A Secret carries them. In the settings, `cert_file`, `key_file`, and `secret_file` must then refer to locations under `/run/cma-server/extension-files/`, for example `/run/cma-server/extension-files/client.pem` for the certificate that the server shows to your assertion callback. The chart value that names the Secret is `server.extensionFiles.secretName`.